An expense app sends receipt text to the Claude API and wants the merchant, date and total back. The prompt asks for only those fields, yet replies sometimes begin with "Here is the extracted information," and the developer maintains a pile of regular expressions to find the values.

Structured outputs on the Claude API fit this case. The feature enforces an output shape defined by a schema, where a prompt instruction merely requests it. It is the choice whenever a free-text answer would come with a preamble or would need parsing. Dropping the preamble also saves time, since Claude writes output tokens one at a time.

The developer defines one schema with merchant, date and total, and reuses it unchanged on every request, because a new or changed schema pays a one-time wait while it compiles. She then confirms on an eval of sample receipts that extraction quality holds.